`ANTHROPIC_API_KEY` should be unset in any environment that calls Claude with a customer's OAuth access token from Claude Platform Linked billing (beta). Some clients send the API key in place of the token when the variable is present, and Anthropic can then bill you instead of the customer. The clients that do this are the `ant` CLI and an Anthropic SDK client that reads the token from `ANTHROPIC_AUTH_TOKEN`.